**Score audit: may this number go in the history?**

A hill-climbing loop on a Claude-powered app (`/claude-api hillclimb`) produces a series of scores on a fixed eval, one per change. The series means something only if its entries measure the same thing. Three candidate entries from a 50-case eval, planned at 3 reps (repetitions per case), show how to judge.

| Round | What happened | Verdict |
|---|---|---|
| v3 | 20 cases run, chosen because they failed before | Not comparable |
| v4 | Dry run resolved 47 cases | Pass should never start |
| v5 | 50 cases × 3 reps, with far more timeouts than baseline | Void and rerun |

**v3.** A round consists of one edit to the real codebase files followed by the whole eval, every case at the chosen rep count. A subset score cannot be set directly against the baseline or any other round.

**v4.** Ahead of each pass, the runner prints the case count × reps × model × estimated cost that it actually resolved, and this is compared with the approved plan. Finding 47 where the plan says 50 is a stop. It is not a warning to acknowledge and move past.

**v5.** The scope was right but the conditions were not. `errors.jsonl` is where a round's infrastructure health is kept: retries, timeouts, and served-model mismatches. When those entries differ grossly from the baseline's, the score is not a usable data point, whether it went up or down. The round is discarded and executed again.